The `k12-lesson-plan-creation` skill, published in Anthropic's GitHub repository anthropics/k12-teacher-skills, tells Claude never to re-type lesson content into a document from memory. Every document in the lesson package, such as the lesson plan, the student materials and the observation template, is made from the lesson's content file, `lesson.json`. Every later change to the content goes into `lesson.json` first.